An agency looks after dozens of client websites and uses Claude Opus 5.5 for routine repository fixes. Volume is growing, and the owner wants a cheaper option without guessing at the quality loss. Model choice is one of Claude Platform's cost-for-intelligence tradeoffs, and Claude Sonnet 5.5 is the next model down in cost and capability.

On Anthropic's internal agentic-coding benchmark of 370 repository tasks, Claude Sonnet 5.5 with no advisor model scored 77.8% at `high`, its default effort level, for $0.33 USD per attempt. Claude Opus 5.5 at its default, `medium`, scored 86.6% for $0.84 USD. Claude Sonnet 5.5 thus landed about 9 points lower at about two fifths of the cost. Its figure comes from one attempt per task. The agency can run both models on a sample of client fixes and compare cost per completed task.